`credential_host_not_allowed` is an error code in the Claude API beta reference, returned with HTTP status 400. It reports that the request includes a host that no credential may reach. The error's `details` field is a `BetaCredentialHostNotAllowedErrorDetails` object, whose only listed field repeats the code:

```json
{"error_code": "credential_host_not_allowed"}
```